A crowdfunding platform drafts campaign pages with direct API calls and runs its backer-update agent on Claude Managed Agents. An engineer tries to copy the setup that lets a cheap model consult a smart one from the first project to the second, limits included.

The advisor feature, in which a faster executor model consults a higher-intelligence advisor model, is configured differently in each product.

- **Messages API:** add a tool of type `advisor_20260301` to the request's `tools`. The advisor tool is in beta, with the header `advisor-tool-2026-03-01`. The definition can carry `max_uses`, which caps advisor calls in a turn, and `max_tokens`, which caps the advisor's output per call.
- **Managed Agents:** set `advisor` in the agent's `multiagent` block. Neither `max_uses` nor `max_tokens` is an option there.

The engineer uses the `multiagent` setting for the backer-update agent and leaves the two limits behind.